A freelance web developer has found why a client's booking calendar shows the wrong date. He worries that a quick patch could break something else, or that the same bug could return in a few months.

Step 4, Fix, of the `/debug` skill covers both worries. The skill is part of the Engineering plugin in Anthropic's knowledge-work-plugins GitHub repository, and Fix is the last of its four steps, after Reproduce, Isolate and Diagnose. In this step the skill directs Claude to do three things.

It proposes a fix along with an explanation, so the developer sees the reasoning as well as the change. It considers side effects and edge cases, which speaks to his fear of breaking something else. It also suggests tests to prevent regression, meaning the return of a bug that was already fixed. He starts the session with `/debug` and a description of the date problem.